Claude Console permission is one of the prerequisites for federating an AWS workload to the Claude API with Workload Identity Federation (WIF). It must cover creating service accounts, federation issuers, and federation rules for the Anthropic organization. The remaining practical prerequisites are on the AWS side: the EKS pod, ECS task, Lambda function, or EC2 instance needs an attached IAM role, and the `aws` CLI or an AWS SDK has to be available inside the workload.